Complete control over where an agent's stored data lives and how it is persisted stays with the developer, because the developer manages the storage backend. Anthropic described this design on September 29, 2025 for a Claude Developer Platform feature that runs entirely client-side and works through tool calls. The feature, which keeps files of information outside the context window, is the memory tool.